# Glossary: the vocabulary of `reach` in the Plugins API

The Plugins API serves Claude Enterprise organizations only. Claude Platform (Claude Console) organizations and organizations with HIPAA readiness enabled cannot use it. The terms below describe one field that it reports for plugin versions.

**`reach`.** A single value that sums up how far a plugin version extends on members' machines and beyond them. It reads `remote`, `privileged` or `contained`, or it is `null`.

**`remote`.** The value for any version that declares an MCP server, a CLI, or something that counts as one of these. Nothing else in the version can lower it. An MCP server or CLI declaration produces `remote` even if the server failed to read a skill's `SKILL.md` or a command file.

**`privileged`.** The value for a version that is not `remote` but meets at least one privileged condition, such as declaring a hook. Uncertainty also lands here: when the server cannot rule a condition out, the version is `privileged`.

**`contained`.** What is left after the other two are excluded. The typical case is a plugin holding only skills, commands and agents, where no file meets a privileged condition.

**`null`.** Unclassified, and never to be read as `contained`. It can appear on a version stored before components were recorded, or on one whose reach could not be determined because a `SKILL.md` or command file was unreadable. Under today's rules, a version with such an unreadable file is `remote`, `privileged` or `null`, never `contained`.

**Storage-time value.** The server normally calculates `reach` when the version is stored, using the rules in force then. A version stored long ago may therefore show a lower reach than it really has.